After upgrading Claude Code, a freelance developer opens the rewind menu and presses `Shift+K` to jump to one end of the message list, as he did for months. The jump doesn't happen. He also wonders whether the old entries in his shortcuts file are now broken.

The change came in v2.1.283. Before that version, the rewind menu's message list ignored `Select` bindings and had five actions of its own: `messageSelector:up`, `messageSelector:down`, `messageSelector:top`, `messageSelector:bottom` and `messageSelector:select`. Keys such as `Shift+K` and `Shift+J` jumped to the ends by default.

The list now uses the Select actions, which serve generic lists, and `Home` and `End` jump to either end. His file needs no rewrite: if `~/.claude/keybindings.json` binds one of the old names, the binding keeps working in this list as the Select action that does the same thing.